**Can a conversation be rescued after a thinking block binding error?**

*Long agent session on the Claude API, now stuck on "The block is bound to a different conversation." Must I start over?*

You can continue it in either of two ways. The beta route is to send the `thinking-binding-controls-2026-08-01` beta header and set `prefix_mismatch_behavior`, on the retry and on every later request in that conversation:

```json
{
  "thinking": {
    "type": "adaptive",
    "block_binding": {"prefix_mismatch_behavior": "drop_block"}
  }
}
```

On Claude Sonnet 5.5 and Claude Haiku 5.5, `block_binding` works only with adaptive thinking, as shown. The other route is to edit the history yourself. Strip the block the error names, plus every `thinking` and `redacted_thinking` block after it, both in that message and in all later messages. Retry, and leave the stripped blocks out of later requests.